**What decides which client interactions my stateless MCP server is allowed to put in a response?**

The capabilities the client declared on that very request. SEP-2575, the Model Context Protocol proposal created 2025-06-18, specified that the per-request `clientCapabilities` in `RequestMetaObject` (the shape of a request's `_meta`) govern what a server may include in the response stream.

Two proposals share the work here. SEP-2322, known as MRTR, defines how server-to-client interactions are embedded inline in a response through `IncompleteResult`. SEP-2575 adds that those embedded interactions are subject to the capabilities on the request being answered. As a finalized historical record, SEP-2575 doesn't reflect later changes, which the current MCP specification and its changelog cover.